**Worked Example: A Database Call Inside a Loop**

Anthropic's article "Optimize code performance quickly" (October 6, 2025) treats database calls in loops at two scales: one function in Claude.ai, and a whole codebase in Claude Code.

**One function.** Claude.ai is presented as a free web interface that needs no setup and works in any browser. Developers paste anything from a few lines to an entire function and receive complexity analysis and optimization recommendations. In the article's illustrative exchange, a user pastes a 20-line function with nested loops and asks: "This function is slowing down our user dashboard. How can I make it faster?"

Claude's illustrated reply names two bottlenecks:

1. The nested loop creates O(n²) complexity.
2. A database call is made inside the inner loop.

Its proposed replacement uses a single query and a hash map lookup.

**A whole codebase.** Database calls made inside loops are known as N+1 query problems. The article describes Claude Code, Anthropic's agentic terminal coding tool, as handling them in this sequence:

1. Scan the codebase for loops that trigger database queries.
2. Identify the ORM (object-relational mapping) patterns responsible.
3. Implement eager loading or batch queries.
4. Measure the query reduction and the response time improvement.
5. Generate tests that prevent N+1 regressions.

The article adds that Claude Code typically identifies further optimizations, such as composite indexes on frequently queried columns or Redis caching for repeated queries.

**Which scale applies.** The article recommends Claude.ai when a specific slow function is under investigation, and Claude Code when the challenge spans multiple files or calls for architectural changes.